File first, question second: that is the order for a PDF request in a batch sent to Claude, and placing PDFs before text is also a general best practice for PDF support. The file's bytes are base64-encoded and declared as `application/pdf`, and the question travels as a separate `text` block. In the Message Batches API both blocks sit in the request's `params.messages`, and the one that carries the file is the `document` block, built below in Python.

```python
import base64

with open("document.pdf", "rb") as f:
    pdf_data = base64.standard_b64encode(f.read()).decode("utf-8")

document_block = {
    "type": "document",
    "source": {"type": "base64", "media_type": "application/pdf", "data": pdf_data},
}
question_block = {"type": "text", "text": "Extract 5 key insights from this document."}

params = {
    "model": "claude-opus-5-6",
    "max_tokens": 1024,
    "messages": [{"role": "user", "content": [document_block, question_block]}],
}
```